**Q: My agent is mid-session and I want to give it an extra operator-level instruction. Should I just update the system prompt on the session?**

That update isn't available. In Claude Managed Agents (beta, header `managed-agents-2026-04-01`), the agent's configured `system` field stays fixed for as long as the session lives. The field is `System` in C# and Go, and `system_` in Ruby.

What you can do is send a `system.message` event, which appends system-level guidance while the session is underway. It adds to the instructions and leaves the configured `system` field untouched. This works only on models that support the event. If you need a different system prompt altogether, provide a `system` override when you create a session.